During code review, Amara notices that her team's Zoom bot creates join credentials that stay valid for about two hours. She wants them to expire within seconds, but Zoom requires at least 2 hours between a token's `iat` and `exp` values.

The bot authentication reference in the Zoom plugin, from Anthropic's knowledge-work-plugins repository, recommends a way to satisfy both. Generate the Meeting SDK JWT (JSON Web Token) signature just before joining and move its `iat` value back in time:

```javascript
const iat = Math.floor(Date.now() / 1000) - 7200;  // 2 hours in past
const exp = Math.floor(Date.now() / 1000) + 10;    // 10 seconds from now
```

With `iat` 7200 seconds in the past and `exp` 10 seconds ahead, `exp - iat` still meets Zoom's 2-hour minimum. The token stays short-lived, which the reference recommends for security. The approach depends on creating the token right before it is used.